# Worked example: explaining three shifts in the dashboards

An administrator runs a third-party (3P) deployment of Claude Desktop with `otlpEndpoint` set, so the app exports OpenTelemetry data to the organization's collector. After the update to v20.3155.1 (2026-12-24), she notices three things.

**The count of users has dropped.** Nobody left. Earlier versions gave each task its own `user.id` in the OpenTelemetry data. In v20.3155.1, all tasks on a computer began to share one `user.id`, so a count of users can fall.

**Typed comments are arriving at the collector.** The release added Good response and Bad response buttons under Claude's replies in the Claude tab, wherever `otlpEndpoint` is set. She checks `otlpContentCapture`, but it has no bearing here: ratings and typed comments go to the collector whatever it says. In v20.3155.1, removing the buttons meant setting `otlpDesktopLogLevel` to `off`, which also stops export of the app's events. She needs those events, so she leaves it alone. Claude Desktop v20.10192.0 (2026-12-29) later added `rateChatsEnabled`, which removes the buttons when `false` while the collector still gets the app's other events.

**Newly set-up computers use tokens at the model provider on first launch.** The release began asking people who open Claude for the first time on a computer what kind of work they do. Because she had set up a connector, a guided setup then ran as each person's first task; a plugin or a marketplace triggers it too. That task uses tokens at the provider, and no setting turns this off.